A contractor writes one helper function that adds `group_by[]=product` to every analytics request, hoping to split each report by app. The request for chat projects is rejected, and the artifacts report never shows a category she had reserved space for.

Both results follow from how the Claude API's organization analytics endpoints treat the product dimension. `/apps/chat/projects` does not support it at all, and rejects a `product` entry in either `group_by[]` or `filter[]`. Her helper must skip the parameter for that endpoint.

On `/artifacts`, only four products occur: `chat`, `claude_code`, `cowork` and `chat_cowork_unified` (Chat and Cowork unified, which is Cowork's features inside claude.ai chat). Those are the surfaces that create artifacts. The fifth product name, `office_agent`, does not appear there, so she can remove that slot from the artifacts chart.